**Q: I wanted to check the network rules of the claude-quickstarts `openshell/` demo, so I ran `curl` via `openshell sandbox exec` against an allowed route. It gave `curl: (7) Failed to connect`. Is the policy broken?**

The policy is working as written; the test is the problem. The network rule names a binary, `/usr/local/bin/ant`, so it covers `ant` and the processes that `ant` starts. The agent's shell is a child of the worker, which is an `ant` process, so the rule applies to it. A command launched through `openshell sandbox exec` is not a child of the worker, and it fails to connect even on one of the six allowed routes.

To test the demo's NVIDIA OpenShell network policy, do it through a session.